**New to this, so checking: the secret token for my Zoom Team Chat webhook goes in an environment variable and not in my JavaScript file?**

That's right. The Team Chat webhook guide in the partner-built Zoom plugin for Claude says to use environment variables, and it reads the secret token from `process.env.ZOOM_VERIFICATION_TOKEN`. A token written directly into source code is shown as the bad pattern. This token is the secret your server uses to verify the signature on webhooks that Zoom sends, and the guide notes that it should match the one in Zoom Marketplace.

```javascript
// ✅ GOOD
const SECRET_TOKEN = process.env.ZOOM_VERIFICATION_TOKEN;

// ❌ BAD - Hardcoded secret
const SECRET_TOKEN = 'abc123xyz';
```